**What Delete project can leave in the new projects experience**

The Compliance API gives Claude Enterprise organizations a Delete project endpoint for claude.ai projects. Calling it requires a Compliance Access Key with the `delete:compliance_user_data` scope. For a project in the new projects experience, the call deletes the project along with its remote sessions, its attachments and the memory Claude keeps for it. A successful call does not prove that everything linked to the project has been erased. Remote sessions, pre-upgrade sessions, scheduled tasks, published artifacts, local files, user uploads and chats can all outlast it.

Sessions account for two of these categories. Although remote sessions are a target of the delete, some of them can remain afterward. The second category concerns projects with a history. A project in the new experience may have been upgraded from a classic project, and sessions that date from before that upgrade can survive. Until the delete runs, the API lists those older sessions under the new project, so appearing in the project's session list does not mean a session will be removed.

Scheduled tasks are handled unevenly. The delete ends some of the project's tasks, while others can go on running. The user who owns such a task can delete it in claude.ai.

Output that the sessions produced is a firmer case. Artifacts published by the project's sessions stay in place after the delete. Files that the sessions left on users' computers or on self-hosted runners stay as well.

Uploads involve two copies. Attaching a file to a message in a project gives the project its own copy, and removing the project can leave the file the user originally uploaded. Finally, some chats can remain after the call.